Claude Mythos, Claude Fable and Claude Opus models make up most of the advisors that Claude Sonnet 5.6 accepts with the advisor tool, which is in beta. The allowed versions are Claude Mythos 5.2, 5.1 and 5; Claude Fable 5.2, 5.1 and 5; and Claude Opus 5.6, 5.5 and 5. Claude Sonnet 5.6 can also serve as its own advisor. Naming anything else, for example Claude Opus 4.8 or Claude Sonnet 5.5, gets a 400 error.